Hannah, a student trying her first Claude Code extension, wrote code to open a panel when she types her command, then wondered why none of her text appeared in it. She had assumed that opening the panel would also fill it.

In a Claude Code mod, `$.ui.open` has a narrower job: it tells Claude Code that the pane exists, and it draws nothing. Claude Code follows up by firing the `ui.render` event to ask the mod what belongs inside. Hannah needs both pieces:

```javascript
on('command.run', { command: 'hello-tabs' }, async ($) => {
  await $.ui.open({ id: 'hello-tabs', title: 'Hello tabs' })
  return {}
})

on('ui.render', { component: 'Pane' }, async ($, e, next) => {
  if (e.requestId !== 'hello-tabs') return next(e)
  const { Text } = $.ui.resolve(e)
  return Text({ children: ['This is the first tab.'] })
})
```

The second hook is the one that puts her text on screen.